Hana owns a bakery and is putting a sign in the window with a square pattern that passers-by can scan to reach her menu. She needs to make it, get the picture for the print shop, change it later, and see which others her team already has.

Those squares are QR Codes, and the Bitly plugin for Claude includes five tools for them. By name, `create_qr_code` fits making one, and `get_qr_code` fits looking one up. The picture for the printer corresponds to `get_qr_code_image`. A later change points to `update_qr_code`, and `get_group_qr_codes` is the tool whose name refers to the QR Codes of a group.

These tools are there because the Bitly plugin handles QR Codes as well as links: its Claude marketplace listing says users can create, track and manage both directly from Claude.